**Q: Any troubleshooting hooks worth building into an iOS Zoom Meeting SDK app?**

Two, according to the Meeting SDK iOS Guide in the partner-built Zoom plugin for Claude, which lives in the GitHub repository anthropics/knowledge-work-plugins. The fourth and final item of its practical guidance reads "Add explicit permission and audio route diagnostics." That means adding deliberate checks for the permissions the app has and for the route that audio is taking. The recommendation follows three others in the guide's list: get a stable join path with the default UI, add host-start and advanced features once that baseline is stable, and move to custom UI only where the user experience requires it.